`theme` and `virtualBackground` are two entries of `featuresOptions`, the feature-switching object in the Zoom Video SDK UI Toolkit's session config, and both take more than an `enable` flag. According to the Zoom plugin's pre-built video UI guide, `theme` also accepts a `defaultTheme` of `'light'`, `'dark'`, `'blue'` or `'green'`. The `virtualBackground` entry also accepts a `virtualBackgrounds` array, in which each object has a `url` and a `displayName`.

```javascript
featuresOptions: {
  virtualBackground: {
    enable: true,
    virtualBackgrounds: [
      { url: '/bg1.jpg', displayName: 'Office' }
    ]
  },
  theme: {
    enable: true,
    defaultTheme: 'dark'            // 'light' | 'dark' | 'blue' | 'green'
  }
}
```